**Running lifecycle commands and limiting HTTP hook headers in Claude Code**

Commands of your own that should run at points in Claude Code's lifecycle are defined under the `hooks` key. HTTP hooks can put environment variables in headers, and the set of variables they may use there is limited by `httpHookAllowedEnvVars`. Each key is allowed in `~/.claude/settings.json`, `.claude/settings.json`, `.claude/settings.local.json`, and organization-deployed managed settings.